Bradley Axen, Block's Head of AI Capabilities, keeps a number of local skills on his laptop, and he told Anthropic in an interview published October 8, 2026 that they make it possible for him to work in the Square web front end. Square is Block's product for sellers. Axen is not a front-end developer by trade, and he gave the skills as an example of context that an individual builds up while working with AI.